# How to run a full initiation report with the initiating-coverage skill

The initiating-coverage skill is part of the equity-research plugin in Anthropic's financial-services GitHub repository. It produces an initiation report, a first-time equity research coverage report on a company, through five tasks. Each request runs one task, so a complete report takes five requests.

**1. Name the task and the company.** These wordings appear in the skill's usage examples:

```
"Use initiating-coverage skill, Task 1 for Tesla"
"Do Task 2 of initiating-coverage for Tesla"
```

**2. Begin with Task 1 or Task 2.** Company Research (Task 1) and Financial Modeling (Task 2) do not depend on each other, so either can come first. Task 1 needs only a company name or ticker symbol. It covers the company's business, management, competitive position, industry and risks, and the skill tells Claude to load the detailed instructions from `references/task1-company-research.md`.

**3. Review before continuing.** After each task, read the delivered output. Ask for the next task in a new request.

**4. Respect the dependencies from Task 3 onward.** The skill's execution order sets these requirements:

| Task | Name | Requires |
|---|---|---|
| 3 | Valuation Analysis | Task 2's output |
| 4 | Chart Generation | Outputs of Tasks 2 and 3 |
| 5 | Report Assembly | Outputs of all previous tasks |

The skill's separate task-selection table gives a longer prerequisite list for Task 4: Tasks 1, 2 and 3 plus external data. Tasks 3, 4 and 5 must each verify their inputs before proceeding.